Model access settings, which let Claude Enterprise organizations restrict Claude models and cap effort levels, are enforced in six products: Chat (web, desktop, mobile), Claude Cowork, Claude Code (terminal, cloud sessions, desktop), Claude for Microsoft 365, Claude Tag, and Claude Design. For Claude Code, enforcement is listed for CLI version 2.1.199 or later. Two products are not yet supported: Claude in Chrome and Claude Security.